**`organization_binding_mismatch`**

`organization_binding_mismatch` is the reason reported when a Claude Sonnet 5.5 `thinking` block is dropped because it was sent by an account that neither produced it nor is linked to the one that did. On the Claude API and Google Cloud Vertex AI, with the beta header, the drop appears in this form:

```
{"type": "thinking_dropped", "reason": "organization_binding_mismatch", "path": ...}
```

Without the beta header the drop is silent.